Claude asks Nadia, a mobile developer, a question during a Claude Code session. She moves to the `Other` row to type her own answer, changes her mind, and presses `Esc` once to back out. The question has not been cancelled.

Nadia has vim editor mode enabled, the vim-style prompt editing set under `/config` → Editor mode. In that mode, cancelling a question from Claude while typing an answer in its `Other` row takes two presses of `Esc`. She presses `Esc` twice and the question is cancelled.

If she dismisses questions often and wants a single key press, Claude Code lets her bind another key to cancel the question. That binding then does in one press what double `Esc` does from the `Other` row in vim mode.